`proxy` is the `DefaultHttpxClient` argument that routes Anthropic Python SDK requests through a proxy server. It takes the proxy's URL, and the resulting HTTP client is handed to the `Anthropic` constructor as `http_client`. The argument wins over `transport`: if you pass both to `DefaultHttpxClient`, requests go through the proxy and don't use the transport.

```python
from anthropic import Anthropic, DefaultHttpxClient

client = Anthropic(
    http_client=DefaultHttpxClient(
        proxy="http://my.test.proxy.example.com",
    ),
)
```